Someone new on a fund's finance team opens a transaction picture and asks what the red, green and orange lines mean. The tres-tx-story skill, which ships in the TRES Finance plugin for Claude Code, colors each arrow and its label by type of movement. Outflows, from the wallet to the contract, are red `#dc2626`. Inflows, from the contract to the wallet, are green `#16a34a`. Gas is orange `#ea580c`.

Nodes get a fill and stroke pair that shows their role. The sending internal wallet uses fill `#EAF3DE` with stroke `#639922`. The receiving internal wallet uses `#dcfce7` with `#16a34a`, the same green as inflow arrows. The smart contract is drawn with fill `#EEEDFE` and stroke `#7F77DD`.